**Q: I assumed Claude Opus 5.5 is cheaper for long coding sessions purely because Anthropic lowered prices. Isn't that the whole story?**

No, pricing is one of three changes. Anthropic attributed the cost effectiveness of Claude Opus 5.5 in long-running, context-heavy sessions to pricing, model behavior, and the Claude Code harness, meaning the Claude Code software that runs around the model. On pricing, per-token rates fell, with cache reads falling most. On model behavior, Opus 5.5 can need fewer turns than other models for the same task, though not on every task. On the harness, Claude Code features added over the preceding six months made better use of the cache.